A GKE cluster's own OpenID Connect (OIDC) issuer has the form `https://container.googleapis.com/v1/projects/PROJECT/locations/REGION/clusters/CLUSTER`. Combined with a projected `serviceAccountToken` volume, it lets Google Kubernetes Engine pods use Workload Identity Federation (WIF) to the Claude API without binding Kubernetes service accounts to Google service accounts. The issuer is specific to the cluster, replacing `accounts.google.com`, and setup follows Anthropic's WIF pattern for Kubernetes.